A backend developer named Tomás has finished the first half of a report tool: small models have read each earnings PDF, and their notes sit in one string. He needs the call that hands everything to a stronger model for the write-up.

Step 6 of the Claude Cookbook recipe "Using Haiku as a sub-agent" (published March 13, 2024) shows that call in the Anthropic Python SDK. After Claude Haiku 5.5 sub-agents, meaning model calls that extract information from individual PDFs, finish their work, the recipe sends the final synthesis request to Claude Opus 5.5 with the model ID `claude-opus-5-5` and `max_tokens=4096`:

```python
from anthropic import Anthropic

client = Anthropic()
response = client.messages.create(model="claude-opus-5-5", max_tokens=4096, messages=messages)
```

Here `messages` is the list Tomás prepares beforehand. It carries the user's question, a request for matplotlib code, and the combined extracted information.